**Mid-stream blocks on Claude Fable 5 and how they are billed**

A mid-stream block is a safety classifier block that hits a Claude Fable 5 request after output tokens have started streaming. It bills two things at normal rates: the request's input tokens and the output that was already streamed. The value of `stop_details.category` makes no difference here. Blocks that occur before any output follow another rule, under which only some categories are charged.